Detaching removes a Claude or Claude Console organization from the parent organization it currently belongs to, a parent organization being the entity that stores single sign-on (SSO) settings. It is requested by contacting support. The action has a cost: it clears the detached organization's existing domain verification and its SSO/SCIM configuration (SCIM is a user provisioning method). For that reason, the organization's admins should be confirmed as aware before the request is made.